"If you want an agent involved in a decision, make the decision look like a pull request." The reasoning behind this advice is that version control already supplies immutable audit trails, approval workflows and line-by-line comments. It pairs with a second claim: "The more of your business you can turn into text in a repo, the more leverage agents give you," since "LLMs are text engines." That covers business configurations, notification templates, dispatch rules, schemas and prompts. Both principles come from ABC Legal CTO Brandon Fuller, in Anthropic's August 17, 2026 story on Claude Managed Agents.